`is_error` on a tool result block gives code using the Ruby SDK's tool runner (beta) for the Claude API a choice of two responses. Raising an exception halts the loop. Logging the error and carrying on lets the result go to Claude, which then deals with the failure. The check below runs after `runner.next_message`, over each block in the content of `runner.params[:messages].last`.

```ruby
if block[:type] == :tool_result && block[:is_error]
  # Stop the loop
  raise "Tool failed: #{block[:content]}"

  # Or log and let Claude handle it
  # logger.error("Tool error: #{block[:content]}")
end
```